**Q: Am I right that the security behind Claude for small business has been checked by outside auditors, rather than just asserted by Anthropic?**

Yes, that is what Anthropic states. Its Claude for small business page says the company's security controls are independently audited to the SOC 2 Type II standard. The page makes two further security claims. Your data is encrypted both in transit and at rest, and safeguards are built into the product and the models to protect you from vulnerabilities and help keep your business and data safe. Anthropic points readers to its Trust Center for the full details.